**Drop it or raise it: sends that a Managed Agents client never retries**

Two groups of failed sends get no further attempt from the `send` helper in Anthropic's Python reference tool loop for Claude Managed Agents (beta; `anthropic` 2.19.0+, Python 3.11+). The first is a final refusal, such as an approval addressed to a session that has been archived. Retrying would bring the same answer, so the helper logs the error, drops the event and returns. This covers statuses below 500 other than 401, 403, 408, 409 and 429. The second group is fatal and propagates as an exception: 401 and 403 from `sessions.events.send`.

```python
if status in (401, 403):
    raise
```